The cwc-makers plugin's `/maker-setup` command, in anthropics/claude-plugins-official, gives Claude a single line for fetching the moremas/build-with-claude repo on macOS or Linux when `git` is not available:

```
curl -L https://github.com/moremas/build-with-claude/archive/refs/heads/main.tar.gz | tar xz && mv build-with-claude-main build-with-claude
```

The line downloads `main.tar.gz` with `curl -L`, pipes it into `tar xz` to unpack it, and then renames the `build-with-claude-main` directory to `build-with-claude`, the name that the Cardputer onboarding steps use.